**Limiting a moderation rule to a place or category**

"Alcohol ads must have a disclaimer" contains two statements: whom it covers and what counts as a breach. The Claude Cookbook content moderation pipeline gives each its own key. Coverage can depend on placement facts that extraction can never know, such as state eq "NJ", as well as on extracted fields, such as ad_category eq "gambling", so it goes in `scope`. The breach goes in `when`, which cannot read context. The Python engine shows the difference:

```python
rr.scope_result = _eval(rule["scope"], {**fields, **(context or {})}, rr.scope_trace)
w = _eval(rule["when"], fields, rr.trace)
```